**One concept where Claude Code had two**

A simpler mental model was the goal of one change in the Claude Code release of January 9, 2026, version 2.1.3. Two features that had been separate were brought together, and behavior did not change as a result. The two things combined in that release were Claude Code's slash commands and its skills.